**A conversation at the whiteboard: Google Cloud and a recipe finder's domain list**

Priya had a recipe finder that called Claude through the Messages API on Google Cloud. Its `web_search` and `web_fetch` tools were limited by `allowed_domains`, the list of the only hosts a tool can reach. She asked Marek about rebuilding it on Managed Agents.

"Which Google Cloud offering are you on?" he asked.

"Does it matter?"

"For web domain restrictions it does. Claude Models on Google Cloud (Anthropic managed) lists the Messages API as Available and Managed Agents as Beta. Claude Models on Google Cloud (Google managed) lists just the Messages API, also as Available."

"We're on the Anthropic managed one. What does Beta ask of me?"

"A beta header. On the Claude API, those headers open up experimental features and new model capabilities before they join the standard API. Managed Agents uses `managed-agents-2026-04-01`."

Priya pointed at her list of cooking sites. "Do I rename the field?"

"No. `allowed_domains` and `blocked_domains` are spelled the same after the move. The contents are what you need to inspect. How long is the list?"

"About ninety sites."

"Then it has to shrink. Managed Agents caps each list at 64 domains, a ceiling that the Messages API doesn't share. It also takes ASCII domains only, so any entry with an accented letter can't come over as written."

"A few entries point at a folder, like `example.com/desserts`."

"On `web_fetch`, those can't stay in that form. Managed Agents doesn't allow a path in a `web_fetch` domain. So the job has three parts: get each list to 64 or fewer, make every entry ASCII, and strip the paths from the fetch list."